**`ant beta:memory-stores:memories create` at the 10,000-memory limit**

`ant beta:memory-stores:memories create` is the CLI command for adding a memory to a Claude Managed Agents memory store (beta). It corresponds to this endpoint:

```
POST /v1/memory_stores/{memory_store_id}/memories
```

Once the store holds 10,000 memories, the call fails. The agent runs into the same wall when it writes a file to an unmapped path, since that is also a write to a new memory. Memories already in the store are unaffected and can still be read and edited.